**Q: Big Zoom recordings, memory worries. How to download, and can I show progress?**

Stream the download. To avoid memory issues, the Recording Download Pipeline in the Zoom plugin (anthropics/knowledge-work-plugins) makes the axios request with `responseType: 'stream'` and sets both `maxContentLength: Infinity` and `maxBodyLength: Infinity` to allow large files. For progress, it reads the total size from the `content-length` response header, adds up the bytes arriving in each `data` event, and logs the ratio as a percentage with two decimals:

```javascript
const totalSize = parseInt(response.headers['content-length'], 10);
let downloadedSize = 0;

response.data.on('data', (chunk) => {
  downloadedSize += chunk.length;
  const progress = ((downloadedSize / totalSize) * 100).toFixed(2);
  console.log(`Download progress: ${progress}%`);
});
```